**When Claude Code strips an MCP tool's UI metadata**

Three problems cause Claude Code to cut down the UI object an MCP server declares for a tool: a `resourceUri` that isn't a string beginning with `ui://`, a `visibility` list containing anything besides `"model"` and `"app"`, or a JSON serialization longer than 4,096 characters. Omitting `resourceUri` or `visibility` is fine. After a failure, a TypeScript Agent SDK application receives at most a `visibility` array with whichever `"model"` and `"app"` entries the server listed. Otherwise the object arrives intact, additional members included, as `_meta.ui` on the `McpServerStatus` tool entry (Agent SDK v0.3.280 or later).